**I've built on plenty of REST APIs, so I assume updating a vault credential in the Claude API is a PUT or PATCH. Right?**

No, the beta Claude API for vaults updates a credential with `POST`. Three operations on a single credential share one path, which contains both the vault ID and the credential ID, and the HTTP method selects the action:

```
GET    /v1/vaults/{vault_id}/credentials/{credential_id}
POST   /v1/vaults/{vault_id}/credentials/{credential_id}
DELETE /v1/vaults/{vault_id}/credentials/{credential_id}
```

Sending `GET` to that path retrieves the credential, sending `POST` updates it, and sending `DELETE` deletes it. The `{credential_id}` segment is what distinguishes an update from a create: a `POST` to `/v1/vaults/{vault_id}/credentials`, with no credential ID, creates a new credential instead.